**Q: I send the same 30 few-shot examples with every Claude API request, plus a different question each time. I put `cache_control` on the very last block, and I never seem to get cache hits. What's wrong?**

Your breakpoint is too late. Prompt caching matches on a prefix: the cache key comes from the exact bytes of the prompt up to the `cache_control` marker. With the marker at the end of the whole prompt, the changing question is part of that key, so each request writes its own distinct entry and no later request ever reads it.

Move the marker to the end of the shared portion. This applies to any large fixed preamble, whether it holds few-shot examples, retrieved docs or instructions.